**Porting note: taking an outcome launcher from Python to other SDKs**

Our Python prototype starts a Claude Managed Agents session (beta) and gives it an outcome, a target result that a grader checks against a markdown rubric. Here `client` is an `Anthropic()` instance and `RUBRIC` is the markdown string.

```python
session = client.beta.sessions.create(
    agent=agent.id,
    environment_id=environment.id,
    title="Financial analysis on Costco",
)

client.beta.sessions.events.send(
    session_id=session.id,
    events=[
        {
            "type": "user.define_outcome",
            "description": "Build a DCF model for Costco in .xlsx",
            "rubric": {"type": "text", "content": RUBRIC},
            "max_iterations": 5,
        }
    ],
)
```

**Behavior to preserve**

1. The create call only references `agent` and `environment`. They are made separately and have to exist before the launcher runs.
2. Nothing follows the `user.define_outcome` event. The agent begins as soon as the event arrives, so a port needs no extra user message event to get it going.
3. `max_iterations` is set to 5 on purpose. The field is optional, and a port that drops it falls back to the default of 3. Values above 20 are not allowed. It bounds the loop in which the agent produces an artifact, the automatically provisioned grader scores it, and the feedback returns to the agent for revision.

**Optional simplification**

The two calls can become one. A session create request accepts a single `user.define_outcome` event in its initial-events parameter, which creates the session and starts work toward the outcome together. The parameter's spelling depends on the SDK:

| SDK language | Parameter name |
|---|---|
| Python | `initial_events` |
| Java, PHP | `initialEvents` |
| C#, Go | `InitialEvents` |